CA revocation on an MCP tunnel in Claude Enterprise breaks traffic without delay. Any install that still uses the revoked certificate authority (CA) sees its requests fail immediately. The failures continue until one of two things happens: an Owner adds the CA again, or the engineer replaces it. Adding it again is never acceptable if the CA's key could be exposed.